**Glossary for user profiles on Claude Platform on AWS**

**User profile.** A record for an end customer whose ID you send with Claude requests so that they are attributed to that customer. On Claude Platform on AWS, you create it in your organization on that platform, with the platform's base URL and authentication.

**Calling principal.** The identity that makes the calls to create profiles. It needs the user profile IAM actions.

**`anthropic-user-profile-id`.** The request header that carries the ID on Claude Platform on AWS, and on Claude Models on Google Cloud (Anthropic managed) as well. Amazon Bedrock is a different platform and doesn't read this header.

**User profile argument.** The SDK argument that takes the ID. On Claude Platform on AWS and on Claude Models on Google Cloud (Anthropic managed), filling it in sets the header above.

**Enforcement fields.** Fields on a user profile that relate to restrictions and bans. On Claude Platform on AWS they don't always report them. The same limitation follows the profiles when you create them in a Claude Platform on AWS organization, in place of a Claude API organization, for use on Amazon Bedrock or Claude Models on Google Cloud (Google managed).

**ZDR.** Zero data retention. To offer it for end customers on Claude Platform on AWS, you accept the **Platform Zero Data Retention terms**. Claude Models on Google Cloud (Anthropic managed) has the same step.

**Verification Portal.** The place where you accept those terms on both of those platforms.